**Mapping a work center to its cell**

To tell which cell a work center belongs to, Claude for Manufacturing looks it up in a table with one column, `Work centers`, listing each machine class's work centers and another, `Cell`, giving the cell's name. The result populates `cell` on both the routing and operation actuals tabs. Unmatched work centers show up in the report with a null `cell`. With no table at all, `cell` is null throughout and the report notes the missing map a single time. The data-consolidate skill reads this `Machine classes` table from `### Machining data` within the `## Plant context` block.